An irrigation planner for small orchards asks Claude Opus 4.8 to schedule watering around soil type, rainfall and pump capacity. Its developer has been pasting "work it out step by step first" at the top of every prompt and wants a real setting for that.

The Claude API has one: extended thinking, where the model reasons before it answers. Adaptive thinking is the recommended mode on Claude Fable and Mythos 5/5.1/5.2, Claude Opus 4.6 and later, and Claude Sonnet 4.6 and later. A raw HTTP call to the Messages API requests it with one field in the JSON body:

```json
{
  "model": "claude-opus-4-8",
  "max_tokens": 16000,
  "thinking": {"type": "adaptive"},
  "messages": [{"role": "user", "content": "Plan this week's watering for block C."}]
}
```

The field matters on Claude Opus 4.8, where leaving `thinking` out means no thinking. Models older than those listed use `"type": "enabled"` with `budget_tokens`.